**The test for earning a line in the brief**

Would the reader act on it today? That question is the bar an item must clear to appear in the morning post. Items that pass are checked against their live source immediately ahead of posting, and the finished text has to fit the length cap while devoting one line to gaps. These decide, verify and write steps are what `agent.md` tells the Daily brief agent to do in Anthropic's Claude Managed Agents quickstart.